**Which headers accompany a request for roles**

Two string headers are defined for a call that lists an organization's roles in the Claude Compliance API, and only one of them is marked optional. The optional one is `x-api-key`. The other carries a version value such as `2026-10-21` and is named `anthropic-version`:

```
anthropic-version: 2026-10-21
```

Both belong to List Compliance Roles, served at `GET /v1/compliance/organizations/{org_uuid}/roles`.